**Upgrading from Opus 4.8 to Claude Opus 5. What changes with thinking, and can I still run without it?**

The default flips. On Opus 4.8 and 4.7, a Claude API request with no `thinking` parameter meant no thinking. On Claude Opus 5, thinking is on by default: omitting the parameter runs adaptive thinking, the same as sending `{"type": "adaptive"}`.

You can still switch it off on Claude Opus 5, with one condition. `{"type": "disabled"}` is accepted only when `output_config.effort` is `high` or lower. This pair of Python arguments to `client.messages.create` is valid:

```python
thinking={"type": "disabled"},
output_config={"effort": "high"},
```

Change the effort to `xhigh` or `max` while thinking is disabled, and Claude Opus 5 returns a 400.